Version number decides the matter for most models: 5.5 or lower puts a model, such as Claude Fable 5.2 or Claude Haiku 5.5, in the older group for schema-constrained output. Claude Mythos Preview is placed there by name. A schema written for this group must still respect the general JSON Schema limitations, adjusted for how these models treat nonstandard keywords, enum capitalization and root-schema references. The group is known as Claude 5.5 and earlier in structured outputs.